Every new exhibit at a city museum needs dozens of wall labels, and the label-layout program runs only as a desktop application. The museum's developer has been replaying recorded mouse macros, which break whenever a dialog moves.

Claude's computer use tool fits this job because it gives Claude screenshots plus mouse and keyboard control of a desktop that the application runs. To enable it, put one entry in the `tools` array of a Messages API request, for example with `claude-opus-5-6`:

```json
{"type": "computer_toolset_20260801"}
```

A request with this toolset goes out without any beta header. Claude Opus 4.7, Claude Opus 4.6, Claude Sonnet 4.6 and Claude Opus 4.5 differ: they support computer use only through `computer_20251124`, which does require a beta header. The tool isn't currently available in Claude Managed Agents.